What should Claude be told when an operator aborts a print batch? The developer of a 3D printing farm's assistant has been writing just "aborted", with no batch number and no word on the parts already made.

For an async tool call on the Claude API, a call whose latest result says `running`, the early ending is a `failed` result whose `content` has three parts in order. First comes whatever identifies the work, such as the job ID. Next comes any output that the application hasn't sent yet. Last comes the closing text: `This tool call was stopped before it finished. Its outcome is unknown.`

```json
{
  "type": "tool_result",
  "tool_use_id": "toolu_01",
  "content": "Job 58: brackets 1 to 9 printed. This tool call was stopped before it finished. Its outcome is unknown.",
  "status": "failed"
}
```

The printers themselves still have to be stopped by the farm's own code.